**I denied `GetBatchInference` on Claude Platform on AWS to stop a role from downloading batch results. Now it can't fetch the batch's metadata either. Is that a bug?**

It is the expected behavior. On Claude Platform on AWS, the single IAM action `aws-external-anthropic:GetBatchInference` authorizes two routes: the one that returns a batch's metadata and the one that returns its results. A statement like this blocks both reads together:

```json
{
  "Effect": "Deny",
  "Action": ["aws-external-anthropic:GetBatchInference"],
  "Resource": "*"
}
```

The pairing matters when you grant the action too, since it covers results as well as metadata. Creating and listing batches are governed by separate actions, `aws-external-anthropic:CreateBatchInference` and `aws-external-anthropic:ListBatchInferences`.